**Q: Our JWT middleware rejects tokens whose `iat` is even slightly in the future. Will that bite us with Claude Managed Agents?**

It can. For a workload authorization grant (beta, by request), the JWT Anthropic signs to identify an agent, the required time check is that the current time falls between `nbf` and `exp`:

```json
{
  "iat": 1796745600,
  "nbf": 1796745585,
  "exp": 1796745645
}
```

With these claims, the grant passes the time check between 1796745585 and 1796745645. `iat` is the signing time. If your authorization server checks it as well, as your middleware does, allow a few seconds of clock skew so that a small clock difference doesn't cause a rejection.